Writing unit tests for a reconciliation tool at a design agency, a developer needs one case that agrees cleanly and one that should be skipped. The daily Security posture check in the Claude Compliance API, which compares stored Activity Feed activities with the endpoint's results, gives both.

The agreeing case is the control `directory_sync_enabled`. The stored activity is `attested` with `accepted_risk`, created at `2026-10-20T15:04:00.220114Z`. The response shows `failed_check_accepted_risk`, `state` `in_force`, and the same time in `attested_at`. Since that status pairs with `accepted_risk`, this is decision-table row 1: Match, with nothing to do.

The skipped case is `allowed_invite_domains`. Nothing is stored, `status` is `descriptive`, and `attestation` is `null`. Set-aside rule S4 skips entries whose `status` is `descriptive`, `not_applicable`, or `not_evaluated`, so the control is set aside before any comparison.